# Administrator questions: the VM behind advanced file analysis in Claude Desktop on 3P

Advanced file analysis lets Claude, in a Chat conversation in Claude Desktop on third-party (3P), run code against attached files and project files.

**What has to be on the device?**
The sandbox VM bundle is required. Claude Desktop downloads it from Anthropic, except where you deployed the offline installer.

**Does Chat have its own virtual machine?**
No. Code runs in the same isolated local VM that tasks use. The environment that Chat gets is intentionally narrower than a task's sandbox, and every command runs independently.

**Does the VM start whenever someone opens a chat?**
For Chat it starts in two situations only: on the first analysis call, or at the start of a turn that has files attached.

**We set `chatAdvancedFileAnalysisEnabled` to `false`. Why is Claude still running code on attachments?**
Unified Claude overrides that value. It is on by default in current versions of Claude Desktop, and on any device that can run Claude's virtual machine it turns advanced file analysis on even where the setting is `false`.

**How do we turn it off, then?**
Add `"Bash"` to `disabledBuiltinTools`. Advanced file analysis and a task's sandbox share one shell tool, so disabling the tool disables the analysis. The entry reaches beyond Chat: Claude also loses the ability to run commands with its shell tool in tasks and Code sessions, including tasks that users start from the home screen.